Three teams at a sports-statistics site want to consolidate on Claude Opus 5.6. The score-caption service on Claude Opus 5 switches reasoning off. The research agent on Claude Sonnet 5.5 has its own reasoning mode. The season-preview writer on Claude Opus 4.6 caps reasoning at a token count.

Each of these Messages API thinking settings has to change:

* **Captions:** remove the `disabled` thinking type, because thinking can't be turned off on Claude Opus 5.6. This applies from Claude Opus 5, 4.8, 4.7, 4.6, 4.5, 4.1, or Claude Sonnet 5.
* **Research agent:** remove the `between_tools` thinking type, a step for code leaving Claude Sonnet 5.5.
* **Previews:** replace the thinking budget with an effort level, since Claude Opus 5.6 rejects budgets. This applies from Claude Opus 4.6, 4.5, or 4.1.

For the effort level, start at `medium` and compare quality, cost, and latency.